Could a brewery simply swap one credential and keep Claude's old connection to its fermentation logs? The head of IT hopes so after a secret turned up in a shared spreadsheet, but the connection's page in claude.ai carries the banner "This is a beta tunnel."

For a research preview MCP tunnel with that banner, any leak is handled by archiving the tunnel, and archiving is permanent. The response has four steps in a fixed order:

1. An Owner revokes each active Tunnels API key.
2. An Owner removes each custom connector that points at the tunnel domain.
3. The Owner archives the tunnel.
4. The team notifies its Anthropic account team.

An Owner here means a member with the Owner or Primary Owner role, who opens the tunnel's page from **Organization settings > Tunnels**.